**Which stop reason means Claude is waiting on my tool?**

*I figured a half-finished turn, with a web fetch still outstanding and my own function requested, would be reported as `pause_turn`. My handler for that never fires. What am I missing?*

Whenever a Claude API response leaves a client `tool_use` block (a call that your code has to execute) waiting on you, its `stop_reason` is `tool_use`. It is never `pause_turn`, even if an unfinished `server_tool_use` block for an Anthropic-run tool appears in the same content. Handle this case in your `tool_use` branch. Run your tools, add the response to `messages` as the assistant message, and follow it with a new user message containing the client `tool_result` blocks.